Reading through failed benchmark runs, Dmitri finds an odd pattern. On the longest questions the agent gathers plenty of good evidence, then ends by asking him to repeat what he wanted to know. Each of those runs is graded as zero.

This is what happens when server-side compaction (Claude Messages API, beta `compact-2026-01-12`) runs without custom instructions. Compaction replaces the history with a summary, and the agent is left with an account of what it found but not what it was asked. The Claude Cookbook's agentic search harness, which runs `claude-sonnet-5-5`, warns that on long questions the agent then frequently asks the user to restate the question, which scores zero.

Dmitri's fix is an `instructions` string on the compaction edit in his Python request:

```python
edit = {
    "type": "compact_20260112",
    "trigger": {"type": "input_tokens", "value": 200_000},
    "instructions": "Begin by restating the user's ORIGINAL QUESTION verbatim and in full.",
}
context_management = {"edits": [edit]}
```